A backend developer has split a large refactor into eight stacked pull requests, and reviewers keep picking up the sixth before the second has merged. He wants a page that makes the order plain and shows which ones are passing checks.

The project-artifact plugin for Claude Code handles this for software projects whose workstreams are pull requests. Its status page numbers the PR sequence so the dependency order is obvious, and it pulls live PR, CI and review state through the `gh` CLI. The plugin lists `gh` as an optional requirement meant for PR-driven projects, so he should have it available for this use. After running `/project-artifact` and pointing it at the repo and its PRs, he can share a page where reviewers see which pull request comes first.